An amateur observatory lets members book telescope time through a chat agent that checks sky forecasts with a tool. The volunteer who maintains it wants two numbers after every call: how much Claude wrote in total, and how much of that was reasoning. He doesn't know where in the response to look.

On the Claude API, both numbers sit in the response's `usage` object. The overall count is `response.usage.output_tokens`, and the thinking count is `response.usage.output_tokens_details.thinking_tokens`. With the Python SDK and `claude-opus-5-6` on adaptive thinking, the read looks like this:

```python
print(response.usage.output_tokens)
if details := response.usage.output_tokens_details:
    print(details.thinking_tokens)
```

The `if details :=` guard follows Anthropic's own Python example. It touches `thinking_tokens` only when the details are there. The thinking figure is already contained in the output figure.